The clinical-trial-protocol skill in the anthropics/healthcare GitHub repository is designed to survive user interruption. It saves all progress in waypoint files, the JSON and markdown files kept in the `waypoints/` directory. A user who stops partway can resume at any time by restarting the skill. On restart, the workflow automatically detects which steps are complete and continues from the next one. The skill describes the result of this design as "No data loss".